**Q: My UI shows just "Based on the search results, " and then nothing. I display one text block from the Claude Messages API reply. Did the web search answer get cut off, and where are the citations?**

The rest is most likely in the next block. With the web search tool, Claude's answer can span several `text` blocks. A plain block without citations can be followed by one that holds the cited claim:

```json
{"type": "text", "text": "Based on the search results, "},
{"type": "text",
 "text": "Claude Shannon was born on April 30, 1916, in Petoskey, Michigan",
 "citations": [{"type": "web_search_result_location", ...}]}
```

Render all the answer's `text` blocks in order, and expect `citations` on some blocks only. Citations are always enabled for web search, so nothing needs switching on.